The list endpoint `GET /v1/organizations/external_storage` in the Admin API returns an organization's customer-owned Amazon S3 buckets for Enterprise Frontier Safeguards (beta), with the newest first. A page holds 20 results by default, and `?limit=` raises that to as many as 1,000. To continue, pass the `next_page` value from the response as `?page=`.

```
GET /v1/organizations/external_storage?limit=1000
```